**Do I have to hand-write a JSON schema for every tool in Go?**

*I'm new to tool use with Claude. Writing schema maps by hand for each tool feels error-prone. Is there a shortcut?*

Yes, if you use the tool runner in the Anthropic Go SDK. `BetaToolRunner` is a beta helper that runs the tool use loop for you, and it generates a tool's input schema automatically from the `jsonschema` tags on a Go struct. Describe the input as a struct:

```go
type GetWeatherInput struct {
    City string `json:"city" jsonschema:"required,description=The city name"`
}
```

Then create the tool with `toolrunner.NewBetaToolFromJSONSchema`, passing a name, a description and a handler function that takes `GetWeatherInput` as its input. The `toolrunner` package is imported from `github.com/anthropics/anthropic-sdk-go/v2/toolrunner`. The tags above mark `city` as required and give it a description.